**Blocking an interactive connector's tool in Claude**

The **Blocked** permission, set on the tool that opens a connector's app, keeps that app out of your Claude conversations. An interactive connector is one that displays an app from a connected service, such as a task tracker's project board, inside the chat. Once its app-opening tool is blocked, Claude can't use that tool at all. A request that used to bring up the app, for example "Show my open tasks", may then get no answer. The connector's remaining tools keep working.